**Q: How can my code detect that Claude declined a request, and what should happen next?**

Check for `stop_reason: "refusal"` on the Messages API response. That value means Claude declined to respond. It arrives in a successful response, so code that only catches API errors will miss it. Read the response's `stop_details` field, then retry the request on a fallback model, meaning another model you use when the first one declines. A Python check on a `response` returned by `client.messages.create`:

```python
if response.stop_reason == "refusal":
    print(response.stop_details)
    # Retry the request on a fallback model
```

In an ordinary `end_turn` response, `stop_details` is `null`. Requests that enable Resumable Messages (beta) follow that feature's own handling for `refusal` in place of these steps.